**Decision guide: may my MCP server ask for input here?**

Model Context Protocol proposal SEP-2322 (Multi Round-Trip Requests, created 2026-02-03) has Final status and is kept as a record of the accepted design, with the current specification holding the authoritative rules. In it, a server that lacks information answers with an `InputRequiredResult`. Three questions settle whether and how to send one.

**Which client request is being answered?** The proposal builds on SEP-2260 and narrows when a server can make requests of the client. A server MAY reply with an `InputRequiredResult` to four requests:

- `GetPromptRequest`
- `ReadResourceRequest`
- `CallToolRequest`
- `GetTaskPayloadRequest`

On every other client request it MUST NOT do so. When the proposal was written, that ruled out `PingRequest`, `InitializeRequest`, `CompleteRequest`, `SetLevelRequest`, `ListPromptsRequest`, `ListResourcesRequest`, `ListResourceTemplatesRequest`, `SubscribeRequest`, `UnsubscribeRequest`, `ListToolsRequest`, `GetTaskRequest`, `ListTasksRequest`, `CancelTaskRequest` and `TaskInputResponseRequest`. Note the similar names: `GetTaskPayloadRequest` is allowed and `GetTaskRequest` is not.

**What goes into the result?** `InputRequiredResult` extends `Result` and adds two optional fields. Fill `inputRequests` (type `InputRequests`) with the requests, such as elicitation or sampling, that have to be finished before the client retries. Fill `requestState` (a string) with whatever state the server wants returned when the retry arrives.

**How is it delivered?** For an ephemeral tool, one that accumulates no server-side state, the normal choice is a single response with no SSE stream. A server that has been streaming messages such as progress notifications may instead put the incomplete response on that SSE stream. This is legal for now and may change in a future SEP. The incomplete response must then be the stream's last message, exactly as an ordinary response would be.